`cma_server-<old-version>.dump.age` is the file name pattern for the encrypted database backup made before upgrading self-hosted Claude Managed Agents. Substitute the number of the release you're leaving for `<old-version>`; a deployment on 0.15.0, for example, produces `cma_server-0.15.0.dump.age`. Before running the backup, make sure no file with the chosen name exists yet. The `age` encryption tool, which writes this file, overwrites an existing one.